**First Java release for Amazon Bedrock and Vertex**

Java developers working through Amazon Bedrock or Vertex got support from Anthropic's library on March 5, 2025. The ability to disable tool calls was added that day as well. Both came in version 0.6.0 of the Anthropic Java SDK (anthropic-sdk-java), a release that also carried a breaking refactor of the multipart form-data implementation.